# Worked Example: A Sandbox That Does Not Start on Amazon Bedrock

A developer using the beta Claude Managed Agents API for Amazon Bedrock creates a session with an `s3_mount` resource and one opening message.

**The request.** The developer calls:

```
POST /anthropic/v1/sessions
```

The opening message goes in `initial_events`. An event sent to a session immediately after creation is a `BetaManagedAgentsBedrockSessionInitialEventParams`, which is defined as `BetaManagedAgentsBedrockUserMessageEventParams`.

**What the service does.** Because the session has an `s3_mount` resource, the request attempts to start the session's sandbox and does not wait for it. An `s3_object` resource would lead to the same handling. Suppose the session accepts the message, but the sandbox does not start. The session is created anyway.

**The tempting mistake.** Seeing that the sandbox never started, the developer considers sending the opening message a second time. That is the wrong step. In a session with an `s3_mount` or `s3_object` resource, messages accepted in `initial_events` are kept if the sandbox does not start, and they should not be sent again.

**Inspecting the resources.** The developer retrieves the session by its `id` to read every resource in full. API responses give each sandbox resource as a `BetaManagedAgentsBedrockSessionResource`, which is one of `BetaManagedAgentsS3MountResource`, `BetaManagedAgentsS3ObjectResource`, `BetaManagedAgentsSandboxPathResource` or `BetaManagedAgentsBedrockMemoryStoreResource`. The list of sessions would not help with this check, since memory stores are the only resources it shows.